**Q: To get the best result from the Engineering plugin's `/code-review`, I should hand over the bare diff, strip out the tests and not bias it with comments. Yes?**

The skill's own tips recommend the opposite. The code-review skill in Anthropic's Engineering plugin (anthropics/knowledge-work-plugins) gives users three of them. First, provide context: statements such as "This is a hot path" or "This handles PII" help focus the review. Second, specify concerns: an instruction such as "Focus on security" narrows it. Third, include tests, so that test coverage and quality are checked too. Following the tips means leaving the tests in and telling Claude what the code does and what worries you.